Token trimming on Claude Platform means removing input that an agent sends to the Claude API but that never affects the answer. Most agent requests carry some of it, and cutting it rarely lowers output quality. The levers form two groups. Input trimming covers dynamic filtering in the web fetch tool, image resizing, tool search with deferred loading, and programmatic tool calling. Context lifecycle management covers context editing and automatic compaction, which control how much history a long loop keeps sending.